**Rewrote an earlier turn on Claude Haiku 5.5. What happens to the reasoning?**

There are two possible outcomes. Claude Haiku 5.5 has preserved thinking, so the Claude API requires the conversation you send to match the record in each `thinking` block's `signature`. If your integration rewrites an earlier turn between requests, the blocks after that turn no longer match. With `drop_block`, you lose the reasoning after the edit point. With `error`, the request fails. The same holds for the other preserved-thinking models, such as Claude Fable 5.1 and Claude Mythos 5.1. Integrations that leave already-sent content unchanged hit neither outcome.